A tool may finish, or report progress, so quickly that its second result lands right behind its first `status: "running"` result, before Claude has responded. The Claude Messages API needs only one of them at that point. If the tool is already done, the final result stands by itself and the initial running result goes away. If the tool is still working, the initial result stays, and the newer output waits until Claude has responded again. These edits clear the async tools 400 error `each tool_use must have a single result`.